**Q: We run an internal gateway in front of the Claude API, and our requests-per-minute cap is a constant in a config file. A colleague says that's fragile. Is it really?**

Your colleague is right. A hardcoded number drifts out of date when Anthropic adjusts your limits, and the gateway then throttles against a value that no longer matches your organization's configuration.

The Rate Limits API, part of the Claude Admin API, exists partly for this job: keeping gateways and proxies in sync. Have the gateway read the current limits when it starts, then read them again on a schedule. In the Python SDK the call is `client.organization.rate_limits.list()`, made with Admin API credentials, and the returned limits include types such as `requests_per_minute` and `input_tokens_per_minute`.